**Q: I'm implementing a server with MCP push events. When nothing is happening upstream, can I just stay silent on the stream?**

Staying silent isn't allowed. The MCP Events extension (SEP-3415, created 2026-10-05) says a server MUST send periodic keepalive messages, `notifications/events/heartbeat`, on every `events/stream` push stream. Without them the client cannot distinguish "nothing to send" from a dead connection.

```json
{"jsonrpc":"2.0","method":"notifications/events/heartbeat","params":{"cursor":"historyId_99850","_meta":{"io.modelcontextprotocol/subscriptionId":1}}}
```

Your server benefits as well. A write to a dead connection fails, so the heartbeat reveals a client that has gone away, and you can then release that subscription along with any upstream resources behind it.